**Q: After I pick some rules in hookify's configure command, how will I know what actually changed?**

Claude shows a summary once the rule files are edited. The configure command in the hookify plugin (anthropics/claude-plugins-official) specifies a heading, "Hookify Rules Updated", with the rules sorted into three groups: Enabled, Disabled and Unchanged. A closing line states when the changes apply. The command's example output is:

```
## Hookify Rules Updated

**Enabled:**
- warn-console-log

**Disabled:**
- warn-dangerous-rm

**Unchanged:**
- require-tests

Changes apply immediately - no restart needed
```

In this example, `warn-console-log` was switched on, `warn-dangerous-rm` was switched off, and `require-tests` kept its earlier state.